**Choosing a caption language by number in the Windows Zoom Meeting SDK**

Spanish is 7 and Korean is 8 among the common language IDs that the Zoom plugin's Windows Meeting SDK captions guide (anthropics/knowledge-work-plugins) lists. English takes 0, Chinese (Simplified) 1, Japanese 2, German 3, French 4, Russian 5 and Portuguese 6. One numbering serves both the language spoken in the meeting and the language to translate into. An app passes the number to `SetMeetingSpokenLanguage()` or `SetTranslationLanguage()` on its `IClosedCaptionController`, here `g_captionController`.

```cpp
err = g_captionController->SetMeetingSpokenLanguage(2);  // Japanese
err = g_captionController->SetTranslationLanguage(4);    // French
```